Lena is writing her doctoral thesis and paid for another month of Claude Pro just a week ago. Today she decided yearly payment suits her better, but she dislikes the thought of throwing away three weeks she has already bought.

Those weeks keep their value. When a Claude Pro plan is switched from monthly to annual billing, any unused time on the current monthly subscription is credited to the first annual invoice. The credit is applied automatically, so Lena doesn't have to request it. She switches under Settings > Billing by clicking "Adjust plan" next to her Pro subscription details, selecting "Get Pro annual plan," reviewing the annual price, and clicking "Confirm subscription." The credit then shows up on that invoice as its own line item.